**403 handling when archiving a federation rule**

Q: What endpoint-specific errors should I catch on the federation rule archive call, and where's the code in the body?

A: The Claude API's Archive Federation Rule endpoint, `POST /v1/organizations/federation_rules/{federation_rule_id}/archive`, has one specific error code: `sandbox_egress_restricted`, which arrives with HTTP status 403. Read it from `error.details.error_code` in the response body. That isn't the only failure possible, because this method, like any other in the Claude API, can also return the general HTTP errors. Have your handler check `error.details.error_code` for `sandbox_egress_restricted` and keep a fallback path for the general errors as well.